**Can I tag an MCP resource with `"audience": "model"` to say it's for the AI?**

No, both the value and the shape need to change. In the Model Context Protocol (MCP) specification version 2026-07-28, `audience` is an optional annotation, meaning a hint to clients, that names the intended audience or audiences of a resource. It is an array, and its valid values are `"user"` and `"assistant"`. For content aimed at the AI side, write `["assistant"]`; for content aimed at the person, write `["user"]`. Listing both, as in `["user", "assistant"]`, indicates content that is useful for both. Clients can use the annotation to filter resources by intended audience.